**We're still pinned to `claude-sonnet-5` and `claude-fable-5`. Must we upgrade to the newest versions before trying pause-and-resume?**

No upgrade is needed, since both are supported. Resumable Messages, the Claude Platform beta behind the `resumption-2026-10-08` header, works with 14 models across five families:

- **Sonnet:** `claude-sonnet-5-6`, `claude-sonnet-5-5`, `claude-sonnet-5`
- **Fable:** `claude-fable-5-2`, `claude-fable-5-1`, `claude-fable-5`
- **Mythos:** `claude-mythos-5-2`, `claude-mythos-5-1`, `claude-mythos-5`
- **Opus:** `claude-opus-5-6`, `claude-opus-5-5`, `claude-opus-5`, `claude-opus-4-8`
- **Haiku:** `claude-haiku-5-5`

`claude-opus-4-8` is the only 4-series model on the list, and `claude-haiku-5-5` is the only Haiku model. Check any other pinned model ID against these names before you add `"resumption": {"type": "enabled"}` to its requests.